Custom roles are the role-based access control (RBAC) feature of Claude Enterprise plans. They do two things. First, they scope feature access by group, so an organization decides which groups can use which features, such as Claude Code. Second, they delegate specific admin areas, including billing, user management and identity, to people who do not hold the Owner role.